Meridian Connector for Xero, listed in the Claude plugin marketplace, gives four example uses in its description: month-end close, books review, new client onboarding and weekly accounts payable. These are presented as examples rather than a complete set, since the listing also says that a firm can build checklists for the other deliverables it produces.